**Q: If a token for my Anthropic service account has the `org:admin` scope, it can do anything in the organization regardless of the account's role, correct?**

That's mistaken. The Anthropic Terraform provider's documentation for the `anthropic_service_account` data source says that a token with `org:admin` scope "can do only what the service account's roles allow." The scope doesn't lift a token above the roles held by the service account, the named non-human identity behind it. You can check the org-level role through the data source's read-only `organization_role` attribute, whose available values are "admin" and "developer". The same documentation also says where the scope is granted: rules granting `org:admin` are managed in the Console.